**Q: I assumed the conversion table from `/review-commerce-agent` starts with the biggest architectural change. Doesn't it?**

It's the reverse: the loop row, about who owns a conversation, is the largest and comes last. Step 3 of this commerce-builder command (anthropics/commerce-agents) produces a conversion table with one line per row of the agent map, and a row that already matches the reference says so.

The evals row comes first when it applies, since evals measure the rest. The request row comes early because it is config and assembly code and shows in the next turn's usage. After presenting the table, the command stops and asks which rows you want converted.